**Q: We resell Claude API access to about two hundred small shops through a single Anthropic organization. How would Anthropic even tell one shop's traffic from another's if something unsafe came through?**

It can tell them apart when you label the traffic with user profiles. A user profile is a record for one of your end customers, created once through the `/v1/user_profiles` endpoints. When a shop's requests are attributed to its profile, a safety enforcement action can apply to that shop instead of your entire organization. The approach is meant for any code that serves end customers: platforms, gateways and resold API access. Creating the profile is only half the job, because attribution happens per request. A call that goes out with no profile isn't attributed to any customer.